Every time a slow grading job finishes, a homework platform for math teachers adds a short `user` message saying "Grading is done," and then a second `user` message with the scores. Claude never sees either one, because the Claude Messages API rejects the request with a 400 containing `` `tool_result` blocks must come before other content ``.

The scores are a late result: a `tool_result` that follows the running result of an async tool call. The announcement sits in its own `user` message right before that late result, and consecutive `user` messages are merged by the API, so the text counts as coming first.

Two fixes apply to content in this position. It can move after the results, or it can be dropped. "Grading is done" adds nothing to a result with `status: "completed"`, so dropping it suits this product. A teacher's real question in the same spot would move behind the scores instead.